**Q: I haven't hooked up Notion yet. My guess is the Small Business plugin won't let me pick Notion pages until I do. Is that how it works?**

No, you can pick it now. Anthropic's brand-style skill tells Claude that if an owner chooses Notion or Canva output while that connector is not connected, it should store the preference anyway. Claude is also to tell you that deliverables fall back to visual artifacts, the styled pages viewed in place, until the connector is connected, and to offer help connecting it. So your saved Output preference would read `notion`, and you would get visual artifacts in the meantime.